The 180-second compilation timeout is the last limit that the Claude API applies to structured outputs schemas. A schema might reach it after passing the explicit check of 256 tools with `strict: true`, if its compiled result is very large. Such results arise because optional parameters, union types, nested objects, and the number of tools interact in ways that can make the compiled size disproportionately large. Some rules and limits differ on Claude 5.5 and earlier models.